`list_payrolls` and `list_pay_periods` are the Gusto tools behind the Payroll section of the business-pulse skill, which belongs to Anthropic's Small Business plugin. If Gusto is connected, the skill uses them to report a single metric, the next payroll run, giving its date and its expected amount. The skill describes that run as "the week's biggest cash commitment." Without a Gusto connector the Payroll section is left out.